Under the `/pre-meeting` skill of Anthropic's Claude for Financial Advisors plugin, outside content may enter the client review prep document only from a connected, vetted provider. Three routes are ruled out: a web search that Claude chose to run, a fetched link, and recall from memory. A search that the advisor asks for is treated as the advisor's own. If no vetted provider is connected, the document draws on no outside source at all.